**Q: Can Claude write homework to go with the chapter it typeset for me?**

Yes. Claude can generate problem sets that complement your course content, with exercises organized by difficulty and appropriate scaffolding or solution frameworks, meaning partial structure that guides students through a problem. After Claude has produced a LaTeX chapter on integration, for example, you can send:

```
Create a separate homework assignment document with 15 integration by parts problems organized by difficulty. Include worked solution templates showing the u and dv selection, but leave the actual integration steps blank for students to complete.
```

The prompt sets the number of problems, the ordering, what the templates reveal (the choice of u and dv) and what students must do themselves (the integration steps).